**Session budgets for unattended sessions in Managed Agents 0.20.0**

A session budget limits what a session spends, and every unattended session on self-hosted Claude Managed Agents 0.20.0 should have one. In this release, a turn that calls sandbox tools or custom tools doesn't stop at 500 model replies, so it can run without a limit. The budget's amount is given in cents: `"500"` means $5. Plan these budgets as part of an upgrade from 0.18.0 or earlier.